**Claude Opus 5.5 at `medium` effort with the 5-minute prompt cache**

Claude Opus 5.5, running Anthropic's 20-issue triage job at its default effort of `medium` with the 5-minute prompt cache and no pauses, averaged $1.02 USD across three sessions. Re-pricing those sessions' recorded token counts so that all input was charged at the input price, with output unchanged, raised the figure to $6.93 USD. Caching therefore saved 85%, a factor of 6.8. The model used thinking in 79% of the requests.